`human_review_exemption_not_approved` is returned with HTTP status 400 by the Claude API's Create a Message endpoint. The code signals that human review is off for the request and that Anthropic has not approved this for the user profile the request names. If no profile is named or attached to the workspace, the missing approval is the organization's. To resolve it, name an approved user profile, use a workspace with human review on, or contact Anthropic support.